According to tres-report-analyzer, a skill in the TRES Finance plugin for Claude Code, three TRES reports have identical tabs: `By Asset`, `By Wallet`, `By Platform`, `By Position`, `Cost Basis` and `raw_data`. The skill separates them by looking at the columns in `raw_data`. A Previous Amount column means the file is Balance Trends. No Previous Amount column means it is Asset Balances. Historical Balance columns, with Time Capsule enabled, mean it is Historical Balance Format.